Orders arrive at a meal-kit company at all hours, and each one passes through a Claude API step that parses dietary notes. The team wants to retire its long-lived key without pausing checkout.

Workload Identity Federation (WIF), which swaps a JWT from the company's identity provider for a short-lived Anthropic token, can be introduced alongside the key. The first step is to configure federation in parallel: create the issuer, service account and federation rule in the Claude Console, and confirm the rule matches the workload's token. `ANTHROPIC_API_KEY` stays in place for now.

Next, check which credential is active from inside the workload:

```bash
ant auth status
```

Seeing the API key reported as the winner is the expected result at this stage and not a sign of bad configuration. The key sits above the federation tiers in the Anthropic SDK's precedence chain, so it keeps serving traffic until it is unset.